# Worked example: collecting an API key through an MCP link request in Claude

A remote Model Context Protocol (MCP) server on specification version 2026-07-28 has a tool that needs the person's API key for a shipping service. It uses elicitation, the MCP feature for requesting input during a tool call, in a Claude chat conversation.

**Step 1: pick the type.** The key is a secret, so a form is ruled out. The specification forbids secrets in forms, and chat leaves form fields unmasked on screen. The server sends a link to its own page.

**Step 2: build the URL.** `https://setup.example.com/key` qualifies: it uses `https`, has no user name or password, has an ASCII host with no `xn--` label, and isn't an Anthropic site. Chat refuses claude.ai, claude.com and some other Anthropic sites, and after a refusal the person can only decline. Claude displays the URL before it's opened.

**Step 3: the person continues too early.** Claude sends the tool call again, but no key has been saved. The server returns a tool error, a result with `isError: true`, saying that the key hasn't been entered. Two alternatives fail:

- Sending the same link request again shows an identical prompt that explains nothing.
- Returning `input_required` with no `inputRequests` and no upload targets doesn't pause anything. Claude calls again immediately, and each call spends a round (one `input_required` result plus the call that answers it).

**Step 4: the request is cancelled.** If the answer is `cancel`, the server returns an ordinary result stating that the request wasn't answered, which lets Claude tell the person.